A Compliance Access Key holding `read:compliance_org_data` can fetch a plugin version's `.zip` file, though that scope works only during periods when the Compliance API is enabled. Alternatively, an Admin API key qualifies if it has `read:plugins` or `read:org_audit`. These three scopes, across those two key types, are the accepted credentials for the Download Plugin Version Archive endpoint of Anthropic's Plugins API, which only Claude Enterprise organizations can use.